**How Claude Approvals signals an unvouched fork commit**

Suppose a rule in `.claude/approvals.yml`, the Claude Approvals policy file, depends on a classifier such as Code Review, and a pull request comes in from a fork. Nobody with write access has vouched for any of its commits yet, so the classifier's answer can't count. Claude Approvals can report this state in the title of its check, which you find in the list of checks at the bottom of the **Conversation** tab. The wording to look for there is **No classifier result counts on this commit**.